**Storing an Agent Proxy bearer token in Kubernetes: what's the command?**

*Our self-hosted Agent Proxy runs in a cluster, so the VM script doesn't apply. How do I get the token in?*

Create a Kubernetes Secret that contains the value alone. Run this in your own Bash terminal, replacing `<context>` and `<namespace>` with the proxy's cluster context and namespace, and paste the token only when the command waits:

```bash
read -rs TOKEN && [ -n "$TOKEN" ] && printf 'Bearer %s' "$TOKEN" | kubectl --context '<context>' -n '<namespace>' create secret generic example-api-token --from-file=example-api-token=/dev/stdin; unset TOKEN
```

The command reads the token silently, stops if it's empty, and adds `Bearer ` because the stored value is the whole header value. It unsets the variable at the end. On success it prints `secret/example-api-token created`.